An events coordinator asks her engineer, Dmitri, to extend their Zoom meeting recorder so it also captures the company's quarterly online presentations, which run as webinars. Dmitri wonders whether he should swap out the permissions the recorder already has.

He should keep them and add more. The RTMS webhooks reference in the partner-built Zoom plugin (anthropics/knowledge-work-plugins) says Zoom RTMS for webinars needs four webinar scopes, added in addition to the meeting scopes:

- `webinar:read:webinar_audio` gives access to webinar audio.
- `webinar:read:webinar_video` gives access to webinar video.
- `webinar:read:webinar_transcript` gives access to webinar transcripts.
- `webinar:read:webinar_chat` gives access to webinar chat messages.

The meeting scopes that stay in place are `meeting:read:meeting_audio`, `meeting:read:meeting_video`, `meeting:read:meeting_transcript` and `meeting:read:meeting_chat`, so the app ends up holding both sets.